A player of a text-adventure game complains about a strange reply from a tavern keeper, and the developer hopes to find the exact exchange in the dashboard. The game runs on Claude Platform on AWS.

The Claude Console **Logs** page won't contain it, because log entries do not include prompts or responses. The page, which needs the Admin role, shows per-request metadata such as time, model, workspace, token counts, and status. That lets her locate the request by its time and check which model served it and whether it succeeded. To reread conversation text, she needs the game's own records.

For totals, the **Usage** page reports token usage by model, workspace, and dimension. When she replays the scene as a test, the new tokens can take a few minutes to appear there.